**Putting the MCP Inspector behind a reverse proxy or TLS**

Once a reverse proxy or TLS fronts the MCP Inspector, browsers send the public origin, such as `https://inspector.example.com`, which differs from the address the Inspector binds. Permit it with `ALLOWED_ORIGINS=https://inspector.example.com`. A `403` from the backend can also come from the `Host` header: some proxy setups rewrite it to a name missing from `ALLOWED_ORIGINS`. For that case, list the name as `inspector.example.com`, or as `.example.com` for a domain plus its subdomains, in `MCP_INSPECTOR_ALLOWED_HOSTS`.